Asana's AI features, built by integrating Claude, were credited with several results in Anthropic's customer story on Asana. The story reported that the features increased goal clarity and productivity for users and helped reduce decision-making time for executives. It added that with Claude handling routine tasks and surfacing critical insights, users can focus on strategic work.